**An empty `allowedChannelPlugins` array**

Setting the Claude Code managed setting `allowedChannelPlugins` to an empty array blocks all channel plugins from the allowlist:

```json
{
  "channelsEnabled": true,
  "allowedChannelPlugins": []
}
```

The block has a gap. `--dangerously-load-development-channels`, the flag for local testing of channels, can still bypass it. To block the development flag too for Team, Enterprise, and Console sign-ins, leave `channelsEnabled` unset instead. Channels, MCP servers that push events into a running session, are in research preview.